**Q: I'm new to Claude Code plugins. Is there a full-sized sample that shows what a skill file looks like inside a big plugin?**

Yes. The plugin-dev plugin in Anthropic's `anthropics/claude-plugins-official` repository has a plugin-structure skill, and its advanced plugin example describes a sample plugin called `enterprise-devops`. Among the files it shows is `skills/kubernetes-ops/SKILL.md`, which opens with this frontmatter (the metadata block at the top of the file):

```markdown
---
name: Kubernetes Operations
description: This skill should be used when deploying to Kubernetes, managing K8s resources, troubleshooting cluster issues, configuring ingress/services, scaling deployments, or working with Kubernetes manifests. Provides comprehensive Kubernetes operational knowledge and best practices.
version: 2.0.0
---
```

The skill's name is Kubernetes Operations and its version is 2.0.0. Its description starts with "This skill should be used when" and then lists the tasks the skill is meant for.